The intervention hooks of the tool runner (beta) are helper features of the Claude SDKs. Error interception, result modification, per-turn retries and the take-over (sending the assistant message and a `tool_result` for every call yourself) are not separate parameters of the Claude API. Their names and behavior vary by SDK: the take-over call is `runner.setNextParams(...)` in Java and `runner.pushMessages(...)` in TypeScript, the function still runs after a take-over in Python and C#, and Go has no take-over.